Thousands of tiny rows land in a spreadsheet each month at a wedding-planning service, because its script fetches Claude usage at the finest resolution and then sums everything into daily totals. The developer wonders which resolution suits which question.

The legacy usage endpoint `/v1/organizations/usage_report/messages`, part of the Usage and Cost API for Claude Console organizations, does that aggregation itself through `bucket_width`, the fixed interval that usage is rolled into. Weekly and monthly reports call for `1d`. Daily patterns, such as which hours couples chat most, call for `1h`. The `1m` width is meant for minute-level analysis.

The monthly spreadsheet therefore needs `bucket_width=1d`, which defaults to 7 buckets and allows at most 31. The script authenticates with an Admin API key or another Admin API credential. Had it been a new integration, the beta Usage and Cost Analytics API would be the place to start.